On Google Cloud, filtering Claude's `web_search` and `web_fetch` domains through the Messages API is Available for all models under either offering, including Claude Models on Google Cloud (Google managed). Setting `allowed_domains` or `blocked_domains` on a Managed Agents toolset is different: it is Beta, needs the `managed-agents-2026-04-01` header, and is not listed for the Google managed offering. The Google Cloud offering that lists both APIs is Claude Models on Google Cloud (Anthropic managed).